**Where to add a connector, skill, or plugin to Claude**

To give Claude a new MCP connector (access to a tool or data source), a skill (instructions for doing a task your way), or a plugin (a package of these), open claude.ai or the Claude desktop app and look at the sidebar. The entry you want is labeled Customize and leads to https://claude.ai/customize. If the label you see there is Plugins instead, use that one.